**Showing IT what Claude was doing**

Tomás, a sales manager, asked Claude to rework a long slide deck, and PowerPoint stopped responding partway through. His IT admin wants to know what was happening at that moment. Tomás has started retyping the conversation from memory into an email.

He can skip the retyping. Claude for M365, which works inside Office apps, lets a user save the chat as a file called the transcript. The transcript shows what Claude was doing when the problem started, which is the detail an admin needs for a crash or hang investigation.

To get it, Tomás goes to the Claude pane, selects **More options**, then selects **Download Transcript**. He sends the file through his usual support channel, along with the time of the problem. The file contains his chat with Claude.